Claude's cited sources are what users should review when Claude, Anthropic's AI assistant, works with web search results. Claude's response is a synthesis of the material it references, and that synthesis may leave things out. The original websites may contain important context or details that never appear in the answer, and a user can find them by reading the cited pages directly.